**Our incident runbook branches on the error type, so every `rate_limit_error` from the Claude Messages API goes down the "too much traffic" path. Is that precise enough?**

It isn't, because two different conditions share that type. An ordinary rate limit and a reached monthly spend cap (the most your usage tier allows per calendar month) both come back as HTTP 429 with `rate_limit_error`. On the Messages API, the distinguishing field sits one level deeper, at `error.details.error_code`. When it equals `enforced_spend_limit_reached`, your organization has crossed its tier's cap. In Python, with `body` holding the parsed JSON of the 429 response:

```python
code = body["error"].get("details", {}).get("error_code")
if code == "enforced_spend_limit_reached":
    runbook = "spend cap"
else:
    runbook = "rate limit"
```

Give the spend-cap branch its own runbook entry, since slowing traffic does not clear it.